# Mock interview: hosting and secrets in Claude Managed Agents

**Interviewer:** A team is building its first agent on Claude Managed Agents, Anthropic's hosted agent service. Which environment type do you start with?

**Candidate:** `cloud`, where Anthropic provisions the sandbox for each session. For a simple job I wouldn't bring up the alternative.

**Interviewer:** What would change your answer?

**Candidate:** Three things move me to `self_hosted`, where their own worker executes the tools: the job needs data or binaries missing from the cloud container, the tools must run on their infrastructure, or their secrets can't leave it.

**Interviewer:** Suppose they self-host on Claude Platform on AWS.

**Candidate:** Then I'd warn them about two differences. Sessions there can't attach memory stores, and the worker proves its identity with IAM, with no environment key involved.

**Interviewer:** Back to the simple case. Their script needs an API key. What does code in the sandbox see?

**Candidate:** A placeholder, provided the key is supplied as an `environment_variable` credential. The swap to the real value happens at egress.

**Interviewer:** Can they retrieve a stored credential later to check it?

**Candidate:** No. Credentials are write-only.

**Interviewer:** The agent also uses a Slack MCP server. Where does that credential go?

**Candidate:** Into a vault. They can use one that exists or call `vaults.create()`, and then add the credential with `vaults.credentials.create()`.

**Interviewer:** How is it linked to the right server, and who renews it?

**Candidate:** An MCP credential is matched to its server by URL, so the URLs have to agree. Refreshing is automatic.